A Claude Code slash command, as the plugin-dev command-development skill describes it, is a Markdown file with optional YAML frontmatter. The frontmatter is a block of fields between two `---` lines, such as `description`, `argument-hint` and `allowed-tools`. The command prompt content follows it and can contain arguments, file references and bash execution. The skill's quick reference shows the format:

```markdown
---
description: Brief description
argument-hint: [arg1] [arg2]
allowed-tools: Read, Bash(git:*)
---

Command prompt content with:
- Arguments: $1, $2, or $ARGUMENTS
- Files: @path/to/file
- Bash: !`command here`
```